**Changing `/tmp` to `/tmp/sandbox` in an approved command (Claude Agent SDK)**

Suppose a user approves Claude's `Bash` call but its `/tmp` paths should point to `/tmp/sandbox`. The approval callback makes a copy of the input and replaces the text in `command`. In TypeScript, `canUseTool` builds `{ ...input, command: (input.command as string).replace(/\/tmp/g, "/tmp/sandbox") }` and returns it as `updatedInput` with `behavior: "allow"`. The Python callback follows, where `ask_user` represents the application's own prompt UI. The technique is known as approve with changes.

```python
async def can_use_tool(tool_name, input_data, context):
    if not await ask_user(f"Allow {tool_name}?"):
        return PermissionResultDeny(message="User declined")

    if tool_name == "Bash":
        sandboxed_input = {**input_data}
        sandboxed_input["command"] = input_data["command"].replace(
            "/tmp", "/tmp/sandbox"
        )
        return PermissionResultAllow(updated_input=sandboxed_input)
    return PermissionResultAllow(updated_input=input_data)
```